**Q: New to all this. Claude Code on my Windows PC can't find files when it searches, and I read that I should get "ripgrep". How do I install that on Windows?**

Open PowerShell and run this command:

```powershell
winget install BurntSushi.ripgrep.MSVC
```

`ripgrep` is a file search program. Claude Code comes with a bundled copy, but that copy may not run on your system, which can leave the Search tool and `@file` mentions unable to find files. The command above installs a separate system copy on Windows.

One more step remains: set `USE_BUILTIN_RIPGREP` to `0`, in your shell environment or in the `env` block of your `settings.json`, so that Claude Code uses the installed copy.